The Workspaces page in the Claude Console (`platform.claude.com/settings/workspaces`) is where a workspace ID can be traced to a workspace name. Given the value of a response's `anthropic-workspace-id` header, look up the name there first. Then open a page such as Files (`platform.claude.com/files`) and choose that workspace in the workspace picker. These two steps lead to the request's resources, such as sessions, files, message batches and skills.